# What stops and what stays when design systems are off in Claude Desktop on 3P

Design systems give Claude brand and style templates to follow when it makes designs and slides in Claude Desktop on third-party (3P). An administrator switches them off by setting `artifactsDesignSystemsEnabled` to `false`, which needs Claude Desktop 19.9903.0 or later. The effects fall into three areas.

**Managing design systems stops.** Users normally handle them on the **Settings > Design systems** page. Claude Desktop hides that page while the key is `false`, which takes away adding, updating and removing design systems, and also changing the default. Asking Claude is not a way around the hidden page, because Claude is equally unable to change a design system in this state.

**Choosing and applying design systems stops.** With design systems on, Claude uses the default or the one a user requests. With them off, a user has no way to select one for a conversation, and both kinds of default go unused. Claude doesn't apply the organization's default, which is the first design system an administrator lists, and it doesn't apply a default that the user picked.

**Earlier work stays.** Claude Desktop deletes nothing when the key is set. A conversation that already had a design system continues with it.

Consider a user who began a product deck with Acme Design System on Monday, before the administrator set the key to `false` on Tuesday. Monday's conversation keeps Acme Design System. A new deck requested in a fresh conversation on Wednesday gets no design system, and the user finds no **Design systems** page in Settings.